The provider-block argument `workspace_id` does one of two jobs in Anthropic's Terraform provider on the Claude API, depending on the credential. Usually it's a check: the provider stops when the credential acts in some other workspace. With a personal or service account key scoped to the organization, it's a selector, and it determines the workspace in place of the credential. Set it in the configuration that manages Managed Agents resources in a workspace that another Terraform configuration created.

```hcl
provider "anthropic" {
  organization_id = var.organization_id
  workspace_id    = var.workspace_id
}
```